A restaurant owner had Claude build a weekly shift planner for her staff and a dashboard of sales by day. She now wants a Sunday column in the planner and a different chart on the dashboard, and she is looking for a way to alter them by hand as she would a slide.

These changes go through Claude. The planner is a custom artifact, the kind Claude builds when work fits none of the standard kinds. A custom artifact, or a dashboard's charts and numbers, is changed in one of two ways: she asks in the conversation, for example "Add Sunday to the planner," or she leaves a comment with Send to Claude checked.

By hand, she can turn on editing in the dashboard, retype a title or caption, and save. Claude Data for dashboards is on paid plans.